A robotics startup's developer spends an afternoon writing pattern matches against error text, hoping to tell "wrong organization" apart from "feature switched off" when a weekly pull of Claude Enterprise security results comes back 404.

That parser cannot work. The Compliance API's Security posture endpoint, `GET /v1/compliance/organizations/{organization_id}/security_posture`, sends one identical body with every 404 `not_found_error`, and a request to a path that does not exist, such as a mistyped URL, receives the very same body. Nothing in it names the cause.

The developer drops the parser and handles all 404s in one branch with two rules. The job does not retry straight away. It also records the organization's result as unknown, because a 404 says nothing about whether that organization has failed controls. Finding the cause means checking the URL, the ID and the organization's availability separately.